Skiers at a resort's voice kiosk ask about the lift pass terms, hear "According to the document," and then silence. The developer had turned on Claude API citations for the terms document in Messages API calls to `claude-opus-5-6`, and the speech engine still reads only the first item of the reply.

With citations enabled, the response `content` is a series of `text` blocks that form one answer when joined in order. A block stating a claim that a document supports carries a `citations` list. Linking blocks have no `citations` key at all.

```json
{"content": [
  {"type": "text", "text": "According to the document, "},
  {"type": "text", "text": "the grass is green",
   "citations": [{"type": "char_location", "cited_text": "The grass is green. ",
     "document_index": 0, "document_title": "Example Document",
     "start_char_index": 0, "end_char_index": 20}]},
  {"type": "text", "text": " and "}
]}
```

The kiosk should speak every block's `text` in sequence and show sources on screen only for blocks that include `citations`.